**Q: I heard Harmony can be combined with scVI when integrating across technologies. Is that an accepted option, or is sysVI the only route?**

It is an option. The sysVI reference in the scvi-tools skill of Anthropic's bio-research plugin lists "Harmony + scVI" as an alternative and says that combining methods can work well for cross-system integration, meaning integration across technologies, studies or labs. The procedure runs PCA first and then applies Harmony for initial alignment, keyed on the `system` column. Harmony is called through `scanpy.external`, and `sc` is scanpy:

```python
import scanpy.external as sce

sc.pp.pca(adata)
sce.pp.harmony_integrate(adata, key="system")
```

From there the reference names two paths without showing code for them: train scVI on the Harmony-corrected embedding, or use the Harmony representation directly.